**Editor's corrections to a team wiki entry on Claude Sonnet 5**

Three sentences in a draft wiki entry about Claude Sonnet 5 on Claude Platform needed fixing before publication. Each appears below with the reason and the replacement.

**Draft:** "The system card shows the prompt that Claude Sonnet 5 uses on claude.ai."

This mixes up two separate documents. Safety evaluations and deployment decisions are what the system card covers, whereas the prompt text has a page of its own.

*Replacement:* "Anthropic publishes the system prompt that Claude Sonnet 5 uses on claude.ai and the Claude apps in the release notes section of the Claude Platform docs: https://platform.claude.com/docs/en/release-notes/system-prompts/claude-sonnet-5. The system card is a different document."

**Draft:** "Claude Sonnet 5 retires on June 30, 2027."

The wording turns a lower bound into a fixed date. Retirement is not sooner than June 30, 2027, and the model's status is Active (legacy), meaning it is still available although Claude Sonnet 5.6 is the current Sonnet model.

*Replacement:* "Claude Sonnet 5 will retire no sooner than June 30, 2027. Anthropic records its retirement commitments for every Claude model, together with lifecycle status, on the Model deprecations page: https://platform.claude.com/docs/en/about-claude/model-deprecations."

**Draft:** "The ID is `claude-sonnet-5` everywhere; ask around if you need to know about aliases."

Amazon Bedrock uses `anthropic.claude-sonnet-5`, and Amazon Bedrock (bedrock-runtime) uses `global.anthropic.claude-sonnet-5`, so "everywhere" is wrong. Aliases also have a published explanation that the entry can link to.

*Replacement:* "The Claude API model ID is `claude-sonnet-5`, and the Amazon Bedrock IDs add a prefix. For the workings of model IDs, aliases, and pinned snapshots, read Model IDs and versioning: https://platform.claude.com/docs/en/about-claude/models/model-ids-and-versions."